**`onInMeeting` and `onIsHost` in the Zoom plugin's captions example**

`onInMeeting(IMeetingService*)` and `onIsHost()` are the two handlers in the complete integration example of the Windows Meeting SDK captions guide in the Zoom plugin (anthropics/knowledge-work-plugins). The first initializes the caption controller, checks which transcription features are available, and starts live transcription with translation. The second is for the host: it enables manual captions and assigns the caption privilege to the host itself. The functions that they call are helpers defined in the same guide.

```cpp
void onInMeeting(IMeetingService* meetingService) {
    initializeCaptions(meetingService);
    
    // Check available features
    checkTranscriptionFeatures();
    
    // Start live transcription with translation
    startLiveTranscription();
}

// For host: enable manual captions
void onIsHost() {
    enableManualCaptions();
    assignCaptionPrivilege(0, true);  // Assign to self
}
```